`/celigo-sql` is a slash command in the Celigo plugin in the Claude marketplace that writes SQL for a Celigo RDBMS (relational database management system) export or import. It uses the right dialect and Handlebars. Six databases are named for it: Snowflake, SQL Server, Postgres, MySQL, Oracle and BigQuery.

```
/celigo-sql
```